An LLM gateway rejects Claude Code's credential when it doesn't recognize the credential as one it issued, or when the value is sent in a header that the gateway ignores. To fix this, confirm that the credential is in the environment variable meant for its kind, and have a revoked key regenerated at the gateway. In Claude Code the failure surfaces as `401` errors about an invalid or unrecognized token. On a LiteLLM gateway, one such message reads `Invalid proxy server token passed`.